Deleting the previous word in Claude Code is the job of Ctrl+Backspace, and on Windows a Backspace keypress can trigger it too. That happens when the terminal delivers the key as `^H`, which Claude Code on Windows reads as Ctrl+Backspace unless the `TERM` variable equals `cygwin` or the `TERM_PROGRAM` variable equals `mintty`. The same input has a different effect on Linux and macOS, where an incoming `^H` counts as an ordinary Backspace.